**A 429 caused by JSON schema compilation in the Claude Messages API**

An organization using the Claude Messages API has a limit on schema compilation. When the JSON schemas in a request cannot be compiled at the moment, usually because that limit has been reached, the API responds with status 429. The `retry-after` header states how long to hold off, and the request can be sent again once that time has passed. This response is identified by the error code `schema_compilation_rate_limit_exceeded`.